A precondition or context, an action the user takes and an expected outcome make up one way of writing acceptance criteria, known as Given/When/Then. The alternative is a checklist, with lines such as:

- [ ] SSO login creates a new account if one does not exist
- [ ] Failed SSO attempts show a clear error message

Claude may use either format for acceptance criteria when it follows the write-spec skill in Anthropic's product-management plugin.